**I can't find where to pass the token in `mcp_servers` on my Managed Agents agent. Is there a header field I'm missing?**

No such field exists. In Claude Managed Agents, the agent declares the server without any auth:

```json
{
  "mcp_servers": [
    { "type": "url", "name": "linear", "url": "https://mcp.linear.app/mcp" }
  ]
}
```

The token lives in a vault, the credential store you attach with `vault_ids` on session create. MCP credentials come in two types, `mcp_oauth` and `static_bearer`, and both are keyed by `mcp_server_url`. When the agent connects to a server at that URL, the token is injected automatically. For the server above, you'd key the credential to `https://mcp.linear.app/mcp`. Vault MCP credentials are the only way to authenticate MCP servers.